**Reviewing what happened in a Claude Code or Cowork session**

The prompts, responses and tool call content of a Claude Code session run from the CLI or from Claude Desktop are accessible to a Claude Enterprise organization. The same holds for Cowork sessions held through Claude, Claude Desktop or Claude Mobile. Content from skills and artifacts is included too, in the form of transcript text. The route to all of this session content is the Claude Compliance API.